A problem with how accounting is set up in Arfiti might involve a posting profile, a transaction-type posting link, a fiscal period, payment terms, a tax code or an account. The Arfiti plugin on the Claude marketplace addresses such problems one at a time, working through Arfiti's MCP tools, with the skill called arfiti-configuration.